A $24,000 reduction in the average price of a new Virginia home, and over a billion dollars saved by Virginians each year, are figures Anthropic reported in "How three YC startups built their companies with Claude Code" on November 17, 2025. The savings came from finding regulatory requirements that were redundant and duplicative. The article says the AI-powered regulatory analysis that helped produce them was the work of Vulcan Technologies.